**Q: If an NDA has a clause our playbook says nothing about, that can make it YELLOW in the commercial-legal plugin, even without contradicting a position. Correct?**

Correct. The nda-review skill in Anthropic's commercial-legal plugin (claude-for-legal repository) defines YELLOW, "needs a lawyer's eyes on specific items", with two triggers. One is that one or more terms deviate from the team's playbook without being categorical deal-breakers. The other is the case you describe: a term appears that the playbook doesn't address.

In either case the skill tells Claude to surface each item individually, so that the approver can make the call on it.